**Does my system prompt go into `countTokens` too, or just the messages? And which property holds the result?**

Include it. In the Claude API TypeScript SDK, `client.messages.countTokens` is called with `model`, `messages` and `system`, and it counts the input tokens of a request before that request is sent. The number comes back in the `input_tokens` field of the response.

```typescript
const system = "You are a helpful coding assistant.";

const countResponse = await client.messages.countTokens({
  model: "claude-opus-5-6",
  messages: [{ role: "user", content: "How do I read a JSON file?" }],
  system: system,
});

console.log(countResponse.input_tokens);
```

Pass the same model, messages and system prompt that you intend to give `client.messages.create`, so that the count describes the request you're about to make. From `input_tokens` you can then estimate the input cost.